**The open, list, skip sequence for a session thread**

The open, list, skip sequence is the way to follow a session thread in Claude Managed Agents (beta) without losing events. First open the thread's stream, which doesn't replay earlier events. Next list the thread's events. Then skip each streamed event whose `id` the list returned. The order matters for a workflow run's thread in particular: right after `session.thread_created` its event list can be empty, because the server writes the first event afterward.